**Looping over the list of tool servers**

Before each nightly job, Rafael wants his script to print every tool server that the agent session knows about. His first attempt looped directly over the returned value and printed a single word, `mcpServers`, instead of any servers.

The method he called, `ClaudeSDKClient.get_mcp_status()` in the Python Agent SDK, doesn't hand back a bare list. Its response is an `McpStatusResponse`, a `TypedDict` that wraps the list of MCP server statuses under one key:

```python
class McpStatusResponse(TypedDict):
    mcpServers: list[McpServerStatus]
```

Rafael needs to index into `mcpServers` first, using that camelCase spelling, and then iterate over the `McpServerStatus` entries:

```python
def print_servers(response):
    for server in response["mcpServers"]:
        print(server["name"], server["status"])
```

Since a `TypedDict` is a plain dict at runtime, he uses square brackets and not `response.mcpServers`.